An internal prompt playground at a game studio shows a "reasoning tokens" number field beside its model dropdown. Testers hit errors on some models, and the developer wants to hide the field wherever it can't work.

That field maps to `budget_tokens` in extended thinking, Claude Platform's deprecated setting for a fixed thinking budget (`thinking.type: "enabled"`). Five models support it:

- `claude-mythos-preview`
- `claude-haiku-4-5-20251001`
- `claude-opus-4-6`
- `claude-sonnet-4-6`
- `claude-opus-4-5-20251101`

On the Claude API's Messages API, the status is available for Claude Mythos Preview, Claude Opus 4.5 and Claude Haiku 4.5, and deprecated for Claude Opus 4.6 and Claude Sonnet 4.6. Claude 4.7 and later models answer such requests with a 400 error, so the playground should hide the field for them. For any model that accepts adaptive thinking, it can offer an effort control.